**Reading a passing check before the irreversible attach**

Attaching a customer-managed encryption key (CMEK) to a Claude Platform workspace can't be undone, and a check on the newly registered key comes just before it. A key that passes produces this Admin API response:

```json
{ "type": "external_key_validation", "status": "success", "error": null }
```

When `status` reads `failure`, the cause is in `error`. Claude Console users run the check with **Verify**. Python SDK users pass the external key ID to the validate method on an `anthropic.Anthropic()` client:

```python
validation = client.organization.external_keys.validate("ekey_<id>")
```